**Q: My plugin is just Markdown skills, with no hooks, settings or servers. Why does the Plugins API report `reach: "privileged"`?**

Search the text for shell commands marked with `!`. In the Plugins API for Claude Enterprise, `reach` classifies how far the served version reaches, and a version that is not `remote` is `privileged` if the text of any skill or command contains such a command. The reason is that Claude Code can run the command when it loads that text. Text that could become such a command once an argument or a plugin option is filled in has the same effect.

Other Markdown files can count too, for example any file named `SKILL.md`. If the server cannot tell which Markdown files Claude Code would load, every one of them can count.